**Q: I'm new to this. When I call the Claude API to turn a disabled key back on, how do I tell it which key I mean? Do I paste in the key's name?**

You identify the key by its ID. The Enable API Key endpoint in the beta organization API takes one path parameter, `api_key_id`, a string holding the ID of the API key. An ID looks like `apikey_01BcDeFgHjKmNpQrStUvWxYz`, and it goes directly into the URL:

```
POST /v1/organizations/api_keys/apikey_01BcDeFgHjKmNpQrStUvWxYz/enable
```

The endpoint also accepts an `anthropic-version` header, which is an optional string, for example `anthropic-version: 2026-10-21`.

The key you name must be a disabled one. Archived and expired keys can't be turned back on, and a disabled Admin API key is re-enabled only in the Console.